**Decision guide: questions to ask before adding Ambiguous to Claude**

*Is the goal shared work between people and agents?* Ambiguous is listed as a plugin in the Claude marketplace and can be added to Claude. Its listing presents it as "the workspace built for human-AI collaboration," with productivity apps reimagined so that work flows between a team and its agents. A team should check whether that description matches its need.

*How many members does the team have?* The listing says that teams of up to five can use all 17 Ambiguous apps for free. A team of three or five meets that condition. A team of six falls outside the stated free offer.

*How will agents connect?* Two routes are named: CLI (a command-line interface) and MCP (Model Context Protocol). The listing claims that agents can get started by these routes in under a minute.

*Which administrative tools are on the list?* The plugin's tool list includes names that begin with `admin_`, in three groups:

- Integrations: `admin_integrations_list`, `admin_integration_update`, `admin_integration_delete` and `admin_integrations_slack_channels`.
- Invites: `admin_invites_list`, `admin_invite_resend` and `admin_invite_delete`.
- Mail suppression: `admin_mail_suppression_create`.

Whoever administers the workspace can compare these names with the jobs they have in mind. Two of the eight end in `_delete`, one for an integration and one for an invite.